Configuring, logging, and auditing the machines where an agent's tools execute is possible when those machines are yours. Doing so brings the tools under your organization's compliance and audit controls, but it alters neither how long conversation history is kept nor what compliance coverage the service has; those are identical for both environment types. The Claude Managed Agents (beta) option that puts tools on such hosts is the self-hosted sandbox, the alternative to a cloud environment.